**Q: `client.Beta.Organization.PluginMarketplaces.New` won't compile. Plugins have `New`, so surely marketplaces do too?**

They don't. In the Anthropic Go SDK, the beta service `client.Beta.Organization.PluginMarketplaces` has neither a `New` nor a `Delete` method, although `client.Beta.Organization.Plugins` has both. The two services are separate and their method sets differ.

The marketplace service has five methods: `Get`, `Update`, `List`, `ValidateArchive` and `ValidateRepository`. All five use paths under /v1/organizations/plugin_marketplaces. With them you can fetch or update one marketplace by its ID, list marketplaces, and run either of two validation calls, each of which returns `*anthropic.BetaPluginMarketplaceValidationReport`.